Account, plan, verification status and the actions available for each mail item determine whether some mail features can be used in Claude. Before any of those factors apply, the user needs a LegalZoom Virtual Mail account, meaning an account with the service that digitizes business and personal postal mail. These conditions are stated in the Claude Marketplace listing for LZ Virtual Mail.